**Does turning on file analysis give Chat a shell on the user's laptop? That's how I understood it.**

That's a misreading. In a Chat conversation in Claude Desktop on third-party (3P), Claude can't run code on the host and has no shell access to it, whichever way the feature is set.

Advanced file analysis is the feature that lets Claude run code against attached files. While it's off, the sandbox virtual machine (VM) is never started for Chat. While it's on, code runs only inside that sandbox and never on the host itself.

Plugins are a separate matter. The hooks and mods of a plugin that the conversation loads run on the device as the user, so some Chat restrictions don't apply to them.